**One user turn, several refusals: agents on the Claude API**

Suppose a user asks one question of an agent built on the Claude API, and the agent hands parts of the work to subagents. More than one of the resulting calls can come back as a 200 with `stop_reason: "refusal"`, all within that one turn. A design that assumes at most one refusal per user turn miscounts this case. The recommended practice is per-request retry budgeting, in which each request has its own allowance of retries.